**What a one-click button needs to know**

A payment reminder button in the email-agent demo (`claude-agent-sdk-demos` repository) has to identify itself, point to its code and hold its inputs. In the conceptual example from the demo's Actions Specification (v2), `instanceId` gives the unique ID (`"act_abc123"`) and `templateId` names the template to run (`"send_payment_reminder_acme"`). The button text comes from `label`, extra context from `description`, and the look from `style` (`"primary"`). The handler's inputs arrive pre-filled in `params`, while `sessionId` and `createdAt` record the owning session and creation time. The object holding all of these is an action instance, created by the chat agent.